Sentra's integration with the Claude Compliance API discovers sensitive data across projects, chats, prompts, and files. It identifies data exposure risks and extends data security and compliance controls to an organization's AI environments. Conversation content such as chats, uploaded files, and projects is provided by the Compliance API for Claude Enterprise and is not available through it for Claude Platform.